**The `client.messages.create` judge call in the Claude Cookbook RAG guide**

`client.messages.create` is the method from the `anthropic` Python library that the Claude Cookbook guide "Retrieval augmented generation" uses to ask Claude to grade a generated answer. The call selects `claude-sonnet-5-5` (Claude Sonnet 5.5), sets `max_tokens` to 1500, and sends the judge prompt as a single user message. Its `stop_sequences` list holds `</evaluation>`, the closing tag of the XML format that the prompt asks the judge to reply in.

```python
response = client.messages.create(
    model="claude-sonnet-5-5",
    max_tokens=1500,
    messages=[{"role": "user", "content": prompt}],
    stop_sequences=["</evaluation>"],
)
```